**Ten minutes, fifteen seconds, sixty seconds: token timing in Claude Tag**

Three numbers govern the time check at a gateway connected through Claude Tag's federated agent access. A token stops being valid 10 minutes after issue and counts as valid from 15 seconds before issue, while the gateway should tolerate up to 60 seconds of clock skew when testing expiry. Confirm too that the gateway's clock shows the right time. The expiry is carried in the `exp` claim and the start of validity in `nbf`.